# What is lost without `parentSettingsBehavior: "merge"`

`parentSettingsBehavior: "merge"` is the opt-in that keeps Claude Code from ignoring parent settings, which are the settings Claude Desktop passes at launch. If Claude Code does ignore them, the effects include these two. A Code tab session under a Claude apps gateway `cli` policy loses its egress allowlist. Plugins that were already installed from user-added marketplaces can continue to load even after those marketplaces are turned off in Claude Desktop's managed configuration.